A landscaping firm runs two agents on Claude Haiku 4.5, and both get a "seek advice now" message before their second turn. The customer-request agent mostly does a lookup and answers, with an occasional full garden redesign. The irrigation planner reliably asks for advice by itself, usually from its fourth turn.

Each needs a later reminder, for different reasons. They use the advisor tool (beta, Messages API, header `advisor-tool-2026-03-01`), where an executor model consults a stronger advisor model. `NUDGE_TURN`, a constant in the client's loop, sets which assistant turn the reminder precedes.

When a workload mixes simple and complex tasks, consider 3, so that two-turn tasks finish before the nudge fires. When an executor already calls reliably, typically starting at turn N, choose a value above N, so that an early call doesn't displace a better-timed one.

```python
NUDGE_TURN = 3  # customer-request agent: mixed workload
NUDGE_TURN = 5  # irrigation planner: first call typically at turn 4
```